A well-constrained research project, according to the Parameter Fixation Strategy skill in Anthropic's bio-research plugin, has one clear fixed parameter, a project choice held constant, with a good rationale behind it. Multiple paths exist within that constraint. The scientist is energized by the focused challenge, and if one approach fails, alternatives exist.